# `onFailure` set to `"block"`

`onFailure` is a setting on a Claude Code hook handler, and the value `"block"` makes the hook deny the tool call when its script can't run. One such case arises on Windows, where Group Policy can block a PowerShell script even with `-ExecutionPolicy Bypass`.

```json
"onFailure": "block"
```

The Windows example that guards against destructive deletions has two handlers, one with `"if": "Bash(rm *)"` and one with `"if": "PowerShell(Remove-Item *)"`. Set `onFailure` on both of them.